**Onboarding conversation: when does Claude Haiku 4.5 let go of its thinking?**

*Two engineers are reading a Claude API request from a weather assistant that runs on Claude Haiku 4.5 with thinking, tool use and prompt caching.*

```text
User:      What's the weather in Paris?
Assistant: [thinking 1] [tool_use]
User:      [tool_result, cache breakpoint]
Assistant: [thinking 2] [text]
User:      [text, cache breakpoint]
```

**Noor:** Two user messages follow the opening question. Do both affect the thinking blocks, the parts that hold Claude's reasoning?

**Davi:** Only the last. Claude Haiku 4.5 keeps thinking for the turn in progress, and a `tool_result` leaves it alone. When we sent the tool's output, `[thinking 1]` stayed.

**Noor:** And the final line is plain text.

**Davi:** Right. Since it isn't a tool result, all earlier thinking leaves the context, and the prompt cache misses from `[thinking 1]` onward.

**Noor:** What does the API work with then?

**Davi:** This version:

```text
User:      What's the weather in Paris?
Assistant: [tool_use]
User:      [tool_result, cache breakpoint]
Assistant: [text]
User:      [text, cache breakpoint]
```

**Noor:** So the tool call and the answer are still visible.

**Davi:** Nothing but thinking is taken out. The user messages, the `tool_use`, the `tool_result`, the assistant's text and both cache breakpoints are all processed.

**Noor:** Is Claude Haiku 4.5 alone in this?

**Davi:** Claude Sonnet 4.5, Claude Opus 4.1, Claude Opus 4 and Claude Sonnet 4 share the default, on platforms that still serve them. Claude Haiku 5.5 and Claude Opus 5.5, among others, keep thinking from all earlier turns. Thinking block clearing can change the default in either direction.